**Q: We reach Claude through our cloud provider rather than Claude Console. Is there anything to set up before applying to the Cyber Verification Program?**

There is a linking step, and it comes before the application. All three tiers of Anthropic's Cyber Verification Program (Defense Access, Red Team Access, and Specialized Access) are available on these platforms:

- **Claude Platform on AWS:** link your account.
- **Claude Platform on Google Cloud:** link your project.
- **Google Cloud Agent Platform:** link your project.
- **Microsoft Foundry:** deploy a Claude model first, then link your subscription.

Amazon Bedrock is a separate case. All tiers are available there too, but access requires a data retention exemption that covers the program.